A plugin maintainer supports users on both old and new versions of a dependency, and wants blocked connections to carry an explanation without accidentally letting them through.

The dependency is the Anthropic Sandbox Runtime, and the behaviour changed in the first release after 0.0.79. The network filter used to allow on any truthy answer from the ask callback, the function that decides hosts no rule covers. A `1`, a string or any object allowed the connection. Such answers now deny.

An older release would read `{ allow: false, reason }` as an allow, because an object is truthy. `SandboxManager.askCallbackDenyReason` is `true` on a release that understands the object, so he checks it first and denies with a plain `false` where it is absent:

```typescript
const deny = (reason: string) =>
  SandboxManager.askCallbackDenyReason
    ? { allow: false as const, reason }
    : false
```